**Context grows back after a summary**

Shrinking an agent's history to a summary does not keep it small, since every later turn adds messages. In a support-ticket run published in the Claude Cookbook on November 24, 2025, input stood at 1,774 tokens on turn 17, just after the first compaction, and had reached 4,914 tokens by turn 24. The history was then compacted a second time under the 5,000-token threshold. Repeated compaction in a single run is something the `compaction_control` parameter allows on the Anthropic Python SDK's beta tool runner, `client.beta.messages.tool_runner` (SDK 0.74.1 or later). That feature is SDK-based, and server-side compaction is the advised choice with Opus 4.6.